**Raw and custom responses in the Anthropic Python SDK**

The Anthropic Python SDK (anthropic-sdk-python) client gained its response-handling options over three releases. Version 0.6.0 (2023-11-08) added access to raw response objects, meaning the HTTP response itself rather than only the parsed result. Version 0.10.0 (2024-01-18) added support for streaming raw responses. Version 0.13.0 (2024-01-30) added support for parsing custom response types.